**Two places to undo a Claude instruction**

Getting Claude to stop using tables can take two steps when the request was made in two places. A conversation where the request was typed keeps it until it is reversed there, for instance by sending "You can stop answering in tables now. Answer in whatever form suits the question." The copy saved for all chats is the standing instruction, and it goes away when deleted in Settings.